**The two endings of the Claude API's CORS 401 message**

The Claude API message `CORS requests are not allowed for this Organization` comes with a 401 when a setting blocks requests sent directly from a browser. It continues in one of two ways. `because of custom retention settings` appears only for data retention arrangements, such as zero data retention (ZDR). `because of its settings` appears for every other setting that blocks browser requests.